**Duplicate user profiles from `user_profiles.create`**

`user_profiles.create` in Anthropic's Python SDK makes a user profile, the Claude API record for one end customer, and returns its `uprof_` ID.

```python
client = anthropic.Anthropic()

profile = client.user_profiles.create(
    access_type="passthrough",
    external_user_details={"reference_id": "cust-8f2a1c", "country": "US"},
)

print(profile.id)
```

If the request times out, the SDK can retry it, which may produce two user profiles from this one call. `profile.id` is the value to save and to send on later requests. The spare user profile is harmless, and deleting it is allowed.